# Walkthrough: a multiagent session returns a thin report

This fictional case follows Aiko, a Developer in a workspace that uses Claude Managed Agents (beta, header `managed-agents-2026-04-01`). A multiagent session produced a dependency report with half its sections empty.

**Finding the owner.** Aiko opens the Claude Console's Sessions page at `platform.claude.com/sessions`. The **Created by** column tells her who started the session, so she knows where to ask about its purpose.

**Looking for errors.** She selects the session, which opens the session viewer. Sessions report errors as `session.error` events, so she reads the **Events** tab of the Inspector side panel. That tab shows raw events for the current thread, and she switches threads through the lanes of the timeline minimap. None of them contains an error.

**Checking tools.** Tool failures are a frequent explanation for odd agent behavior, so tool results come next. The Inspector's **Tools** tab lists failures for each tool, and one tool shows several. She selects it, jumps to a call in the transcript and sees that the input named a path that doesn't exist.

**A false alarm about cost.** Along the way she adds up the threads' costs and gets a figure that differs from the session's `list_cost`. That is expected. Each thread's `usage` has its own `list_cost` and `active_seconds`, but those values are rounded separately and leave out the session's running-time cost. She records the session figure, the authoritative one.

**Preparing for next time.** Reconstructing the run took longer than fixing the path. She adds logging instructions to the agent's system prompt, asking it to summarize what it did and what it found, including any step it couldn't complete.